# Troubleshooting retries on message threads (beta, Anthropic TypeScript SDK)

A message thread, created with `client.beta.messages.thread(...)`, holds a conversation on the server. An automatic resume is the SDK continuing a turn that stopped early, as `betaAutoResumeMiddleware` does.

**The user's message appears twice after a retry.**
`thread.send()` or `thread.stream()` failed after the thread had kept the message, and the retry sent it a second time. Compare the length of `thread.messages` with its length before the call. If it grew, call `send()` with no messages. If it did not, make the same call again.

**Output was billed twice, or a tool ran twice.**
Trying again after an automatic resume fails, or after you leave its stream, starts the call over. Output is billed again and tools can run again.

**The retry is missing settings from the original call.**
In that same situation, the thread keeps the call's container, plus its `system` and `tools` if that call created the thread. All of the call's other params and options have to be passed again.

**The retry follows a call that started a container.**
When the call that you are repeating started the container the thread kept, call `thread.update()` before trying again and set `container` to `null`. If the container has skills, set it to just `{ skills: [...] }`.

**It is unclear whether to pass a resumption token again.**
If you gave the thread a resumption token and the thread didn't keep your message, pass the token again. Otherwise the token remains in `thread.params`, and it must be removed if those params are reused with other messages.